`releaseZoomCCService(key)` is the last cleanup call in the Zoom Contact Center Android SDK lifecycle guide from the partner-built Zoom plugin, and it belongs in teardown paths such as `onDestroy`. Two earlier steps are conditional. The app ends the engagement with `endChat` or `endVideo` when needed, and it calls `logoff()` when it needs callbacks to stop.

```
logoff()
releaseZoomCCService(key)
```